**Q: What comes back from each solver agent in the math-olympiad workflow? I'm curious whether a right answer alone counts.**

Each solver agent in the math-olympiad skill, from Anthropic's anthropics/claude-plugins-official repository, returns only its final state and none of the intermediate rounds, in this format:

```
**Verdict**: complete solution | partial result | no progress
**Rounds**: [how many verify→correct cycles]
**Method**: [key idea, one paragraph]
**Detailed Solution**: [full step-by-step, every step justified]
**Answer**: [if applicable]
**Self-verification notes**: [what you caught and fixed; remaining concerns]
```

A right answer alone doesn't count. The solver prompt states: "A correct answer from flawed reasoning is a failure. If incomplete, say so honestly. Never hide gaps."